An IT manager learns that one of her analysts copied a Claude Code setup from an Anthropic repository on GitHub. The setup stopped working, and she asks whether the company can expect a fix or a support channel.

If the setup came from claude-code-playground, the answer is written into the entry README template, which ends with this footer:

> Shared as-is as part of claude-code-playground. Not an official Anthropic product; no support or maintenance is implied. See the root README and LICENSE.

The footer says that the entry comes as-is, has no official product status and implies neither support nor maintenance. It also sends readers to two files, the root README and LICENSE. The root README adds that Anthropic's DevRel team maintains the repository, but that examples may break as Claude Code, the Claude API and the models change.